Helen manages a dental supply distributorship and already has plenty of reports. What she lacks on Monday is a decision about where to start, and she often forgets to pull the reports at all.

The /monday-brief skill, part of the Claude for Small Business plugin, ends with a ranking step. After reading her connected tools and writing a section for each, Claude produces a short list of things to act on first and gives the reason each item made the list. Helen can judge the reasoning herself instead of accepting a bare order.

To stop relying on memory, she puts the brief on a schedule. The one-page brief is ready every Monday morning only if it has been scheduled, so that step is hers to take.